# Troubleshooting: attaching an AWS KMS key on Claude Platform on AWS

**Situation.** A request to Update Workspace (`POST /v1/organizations/workspaces/{workspace_id}`, beta organization API of the Claude API) sets `external_key_id` to attach a customer-managed encryption key (CMEK) and comes back with an error. When the field is set successfully, the data stored for that Workspace is encrypted with the key.

**The key policy may be at fault.** Claude Platform on AWS validates the key against the Workspace at the moment of attachment. A problem in the key policy therefore shows up as an error on this very request.

**CMEK may not be enabled.** Setting the field requires CMEK to be enabled for the organization. Key configurations are created through the External Keys API.

**The value may be in the wrong form.** On Claude Platform on AWS, the value for an AWS KMS key is the key's ARN.

**The Region or key type may not fit.** The organization's own key has to be a single-Region key, and it has to be in the same Region as the Workspace.

**The key may belong to another account.** A key outside the Workspace's AWS account can be attached in one way only, by updating an active Workspace.

**A key may already be attached.** `external_key_id` is write-once, so detaching or replacing the current key isn't possible. If the intent was rotation, no Workspace update is needed: rotate the underlying key in the cloud KMS, and the `external_key_id` value remains what it was.